**Some files in my Managed Agents session listing give me a 400 when I download them in Go. If they're listed, shouldn't they all be downloadable?**

No, appearing in the listing doesn't guarantee that. Each file returned for a Managed Agents session (beta) has a `Downloadable` field, and a download of a file where it is false fails with a 400 error. With the Anthropic Go SDK, test the field before downloading and skip those entries:

```go
files := client.Beta.Files.ListAutoPaging(ctx, anthropic.BetaFileListParams{
    ScopeID: anthropic.String(session.ID),
    Betas:   []anthropic.AnthropicBeta{anthropic.AnthropicBetaManagedAgents2026_04_01},
})
for files.Next() {
    f := files.Current()
    if !f.Downloadable {
        continue
    }
    // call client.Files.Download for f.ID here
}
if err := files.Err(); err != nil {
    panic(err)
}
```

That guard keeps a loop that panics on download errors from stopping at the first non-downloadable file.